`httpx2`, an API-compatible fork of `httpx`, is the library that carries the Anthropic Python SDK's requests. Customizing the HTTP layer, including proxies and transports, means building your own `httpx2` client and supplying it as `http_client`. The fork and the original are separate packages, and the SDK raises a `TypeError` when it receives a client from `httpx`. The SDK's `DefaultHttpxClient` is the class to prefer over a raw `httpx2.Client`, because it preserves defaults such as timeouts and connection limits.

```python
from anthropic import Anthropic, DefaultHttpxClient

client = Anthropic(
    http_client=DefaultHttpxClient(
        proxy="http://my.test.proxy.example.com",
    ),
)
```